**Q: I'm writing our runbook for Claude encryption keys on Azure. Which application identity should it list as Anthropic's?**

List the multitenant application `anthropic-cmek-client-us`, client ID `8635ae1a-3e5d-44e8-a4ed-e0f614466f87`. When you set up a customer-managed encryption key (CMEK) for Claude Platform or Claude Enterprise with Azure Key Vault, Anthropic reaches your key through that application. Record both values exactly, and grant access only to that published name and client ID.

Add a rule to the runbook as well: an ID or application name that arrives by email or chat is never to be used. If a colleague forwards a different value, the operator should ignore it and keep to `anthropic-cmek-client-us` and `8635ae1a-3e5d-44e8-a4ed-e0f614466f87`.